Manual setup piles up when a company opens one Slack channel per project and wants Claude to follow separate instructions in every one of them. Someone would have to visit each channel's configuration and later check it again. A Claude Enterprise organization can move both jobs, configuring and auditing, into systems that it already runs. The interface for this is the Claude Tag API, which controls Claude Tag (Claude as a Slack teammate). It is a beta feature, and organizations outside Claude Enterprise can't use it.